Keeping information discoverable without letting it hog the context window is the goal behind a placement rule for Claude Code plugin skills. Schemas, examples and detailed reference material go into references files, and the main `SKILL.md` file retains just the essential procedural instructions and workflow guidance. Detail belongs in `SKILL.md` only when it is truly core to the skill, and nothing should appear in both places. This is the "Avoid duplication" advice in the skill-development skill of Anthropic's plugin-dev toolkit.